**Same messages, no cache hit: why?**

A team edits nothing in its message text, yet the first Claude Sonnet 4.6 request after a deployment finds nothing in the Claude API prompt cache. The deployment did one thing: it replaced `thinking.type` of `"enabled"` and its `budget_tokens` with `thinking.type` of `"adaptive"`. That edit explains the miss. What the cache stores includes the thinking configuration along with the text, which makes a miss on the first request a known effect of migrating from extended thinking to adaptive thinking.